# Worked example: one skill's path through a Claude organization library

Priya works at a company on a Claude Enterprise plan where Publishing is set to "Requires review," meaning that skills and plugins users submit must be approved before they reach the organization library. She builds a skill for formatting weekly reports and submits it.

**Monday.** Marco, an Owner, opens her request. Her proposed offering is already selected, but he is free to change it, and he also chooses who gets the skill: everyone or specific groups. He narrows it to one group. The instructions seem unclear, so instead of clicking "Approve" he clicks "Request changes" and leaves Priya a note.

**Tuesday.** Priya resubmits, then keeps tinkering with her own copy. Marco doesn't see those later edits, because a reviewer looks at exactly the version that was submitted. He approves it, and the skill is published.

**Wednesday.** The skill now appears on the "Inventory" tab of Organization settings > Plugins & skills, which lists every approved item along with skills and plugins that users created or shared. Marco sets the **Source** filter to "Your organization" to show only the organization's items.

**The next month.** Priya's personal copy has improved, yet colleagues still run Tuesday's version. Her edits reach the organization only after she submits a new version and it is approved. Until then, users stay on the currently approved version. Once Marco approves the update, everyone who uses the skill receives it automatically.

**A year later.** Priya leaves the company. The report skill remains in the library, since published items are managed by the organization rather than by their author.